**Which Bolta for Social Media Component Fits the Task?**

Bolta for Social Media is a Claude marketplace plugin that plans, writes and schedules posts in your voice, keeps you posting every week with Bolta routines, and runs launch campaigns. By default, nothing is published until you say yes. These questions help match a situation to one of its components.

**Do you need posts drafted, weekly posting or a campaign?** Use the bolta component, which runs social media in Bolta. It drafts in your voice, decides what waits for your yes, posts weekly with Bolta routines, answers comments and sets up voice. It also runs 1-4 week campaigns for a launch or sale, so a three-week sale falls within its range.

**Are 8 or more posts waiting?** The listing recommends clearing-house at that point. It reads everything in Bolta that awaits your yes and gives back numbered advice to approve, edit or drop. That advice is checked against your voice, your best posts and what you already have scheduled. Nine waiting posts would meet the threshold, while five would not.

**Are 10 or more reply drafts, comments or mentions waiting?** That is the listing's cue for community-triage. This component sorts your waiting comments and mentions into three groups: reply, leave, or hand to a person. It ranks them by urgency and by buying interest.

Suppose a launch campaign is under way, with 11 posts and 14 comments waiting. Both thresholds are met. The posts call for clearing-house and its approve, edit or drop advice, and the comments call for community-triage.